A small architecture firm connects Claude Enterprise to its project archive through an MCP tunnel on one Docker Compose host. While changing credentials, the IT lead wrote the new connect token to `data/connect-token` and started a second tunnel client to pick it up. That client never logged `relay authenticated`. The archive still answers, so she considers leaving things until Monday.

The archive works because the old tunnel client keeps serving when the second one fails. A tunnel client reads the connect token at startup, however, and the stored file now holds the new token. If the old client restarts, it reads that stored token in place of the one it has been running on.

She should recover now, in the same shell: read the cause with `docker logs "$NEW"`, run `docker rm -f "$NEW"` (`NEW` holds the second client's container ID), and store the old token again if the cause can't be corrected immediately.